**`web_search_20250305`, `advisor_20260301` and a custom tool in Python**

`advisor_20260301`, the beta advisor tool of the Claude Messages API, sits between two other entries in this Python `tools` list. Web search is limited to five uses by `max_uses`. The advisor entry names `claude-opus-5-6` as the model that gives the executor strategic guidance. The last entry, `run_bash`, is a client-side tool taking a `command` string.

```python
tools = [
    {"type": "web_search_20250305", "name": "web_search", "max_uses": 5},
    {"type": "advisor_20260301", "name": "advisor", "model": "claude-opus-5-6"},
    {
        "name": "run_bash",
        "description": "Run a bash command",
        "input_schema": {
            "type": "object",
            "properties": {"command": {"type": "string"}},
        },
    },
]
```